**Q: Is the MCP tunnel feature on Claude Platform generally available? I'd like to deploy it to our cluster this week.**

No. MCP tunnels on Claude Platform are in research preview, and you have to request access before you can try them. The request form is at https://claude.com/form/mcp-tunnels.

Submit that request first, because the Kubernetes route (installing the tunnel stack with the Anthropic Helm chart) is part of the same preview. This status describes MCP tunnels on Claude Platform. If your organization wants MCP tunnels in Claude Enterprise, look at the separate guidance for that product.